**We wrote our own Kubernetes manifests for cma-server. Which namespace does the Vault role bind to, `cma`?**

Not `cma`, which is where the sandboxes run. Bind the Vault Kubernetes role to the namespace and service account of the self-hosted Claude Managed Agents server itself.

The `kubernetes` login method suits an install of your own like yours, provided the server pod has a service account token, because the server logs in to HashiCorp Vault with that token:

```yaml
secret_store:
  type: hashicorp_vault
  address: https://vault.internal:8200
  prefix: cma-server/prod/
  kubernetes: { role: cma-server }
```

Should you move to the server Helm chart, this method won't work: the chart gives the server's pods no service account token. Use `approle` with the chart.